**Decision guide: which Help Center article fits a Claude admin task?**

Admins setting up Claude for an organization can pick a Help Center article by the kind of task in front of them. Claude Academy lists the articles below among its admin references.

**The task is about identity and who has access.**

| Task | Article |
|---|---|
| Preparing to enable single sign-on (SSO) or provisioning | "Before you turn on single sign-on (SSO) or provisioning" |
| Configuring SSO | "Set up single sign-on (SSO)" |
| Configuring provisioning | "Set up provisioning" |
| Understanding roles | "Roles and permissions" |
| Handling members and seats | "Manage members and seats" |

**The task is about securing access.** Three controls have their own articles. To restrict access by IP address, read "Restrict access with IP allowlisting." For tenant restrictions, use "Enforce tenant restrictions." Session security is covered in "Configure session security settings."

**The task is about governance.** A question about data retention goes to "Custom data retention controls." An admin looking for audit logs needs "Access audit logs." Questions about the visibility of projects and how they are shared belong to "Project visibility and sharing."

**The task is about extending Claude or searching.** Connectors are the feature used to extend Claude, and "Use connectors to extend Claude" covers them. Enterprise search has a separate article, "Use enterprise search."

One task can cross groups. An admin who is asked to turn on SSO and also limit access by IP address needs the preparation article and the SSO setup article from the first group, along with the IP allowlisting article from the second.